Removing a thinking block from a Claude conversation with many tool calls can invalidate a larger part of the cache than a developer expects. The reason is placement: when Claude reasons after tool results, additional thinking blocks sit among those results. Whether a block is dropped or cleared, more cached content is invalidated. This caching consideration comes with interleaved thinking, the adaptive thinking behavior in which Claude reasons between tool calls.